Several flagged blocks can trace back to one edit. Consider a harness calling Claude Fable 5.1 with the beta header `thinking-binding-controls-2026-08-01` and no `prefix_mismatch_behavior` value. If it rewrites an early message and the Messages API returns no error, every later thinking block has failed the check that ties it to its original conversation, yet all of them reach the model as sent and all are billed. The response lists each one in `input_transformations` with the reason `prefix_binding_mismatch`, the only reason this entry type carries, under the type `thinking_mismatch_allowed`.